Catching violations at PR (pull request) time is the purpose of automated review bots that encode a team's known pain points. Such bots can be created with Claude, according to Anthropic, whose data engineering team hands much of its reactive work to Claude. Building these review bots is one of the listed learning topics in the webinar "Claude Code for Data Engineering", offered on demand.